Staring at failed test cases tells the builder of a construction-site daily report tool nothing about why the app is expensive. Most reports pass the eval. The tool, built on the Claude API, simply costs too much per site and takes too long to return a draft at the end of a shift.

The mismatch is in the starting point. `/claude-api hillclimb` begins from the eval's failures: it runs the eval, reads what went wrong and changes something in the codebase. `/claude-api cost-optimize` begins from where the money goes, and `/claude-api latency-optimize` begins from where the time goes. After a hill-climb whose goal was neither cost nor latency, those two are the workflows to reach for when price or waiting time is the complaint. In both, the existing eval serves as the check that report quality holds.